**We have dozens of GitHub accounts connected and one app install with thousands of private repos. Will the repository search in Claude Tag admin settings find them?**

It should cover a setup like that, within one stated limit. The Claude Code 2.1.302 release (October 16, 2026) improved repository search in Claude Tag admin settings in two ways.

First, the search was extended to cover up to 100 connected GitHub accounts, so a few dozen accounts fit. Second, it began finding private repositories past the first 5,000 of a GitHub App install. If a private repository failed to turn up in a very large install before that release, search for it again.